To ask about New York's temperature with a weather tool written as a Java class, an application needs types from two packages of the Anthropic Java SDK. The model constant `Model.CLAUDE_OPUS_5_6` comes from `com.anthropic.models.messages.Model`. The request builder and the response type are beta types. Given an `AnthropicClient` named `client` and a tool class `GetWeather`:

```java
BetaMessage response = client.beta().messages().create(
    MessageCreateParams.builder()
        .model(Model.CLAUDE_OPUS_5_6)
        .maxTokens(2048)
        .addTool(GetWeather.class)
        .addUserMessage("What's the temperature in New York?")
        .build());
```

Both `MessageCreateParams` and `BetaMessage` in this call resolve through `import com.anthropic.models.beta.messages.*;`.